A reviewer reading a teammate's pull request sees a list of three tools in the agent's setup and comments, "Good, so the agent can only use these." The author isn't sure that is what the list means.

The reviewer has it wrong. In the Claude Agent SDK, `allowedTools` (TypeScript) or `allowed_tools` (Python) is a pre-approval list: the tools named in it are approved ahead of time. It is not a restriction, since any tool missing from the list remains available to the agent.

```python
options = ClaudeAgentOptions(
    allowed_tools=["Read", "Glob", "Grep"],
)
```

The TypeScript equivalent is `allowedTools: ["Read", "Glob", "Grep"]`. This setup pre-approves `Read`, `Glob` and `Grep` for the session, and the pair should not count on it to keep other tools away from the agent.